Marta builds a weather-data service for farmers, and she runs one copy of her remote MCP server in Europe and another in North America. While submitting it to Claude's connector directory, she wonders which address to give.

The submission portal's **Connection** step asks how users reach the server and offers three options:

* **Universal URL**: one address that every user connects to.
* **Multiple URLs**: a fixed list of labeled addresses, such as one per region, from which users pick when they connect.
* **URL pattern**: an anchored regular expression. Each user types their own URL, and Claude accepts it only if it matches.

Marta has two known addresses, so **Multiple URLs** fits. She labels one for each region, and farmers choose theirs at connection time. A listing with different URLs can be published only once it has the **Verified** label, and its review takes longer.